Mei is writing a Python flashcard generator for language learners. Her request to Claude succeeds, but her code treats `message.content` as a string, and she isn't getting the plain sentences she wants on the cards.

In the Anthropic Python SDK, `message.content` is a list of blocks. Each block has a `type`, and blocks of type `"text"` carry Claude's words in `block.text`. The fix is to walk through the list and test the type before reading the text:

```python
import anthropic

client = anthropic.Anthropic()

message = client.messages.create(
    model="claude-opus-5-6",
    max_tokens=1000,
    messages=[{"role": "user", "content": "Give five Spanish words about weather."}],
)

for block in message.content:
    if block.type == "text":
        print(block.text)
```

With the `if` check in place, only text blocks from the Claude Messages API response are printed, and Mei can place those strings on her cards.